**`.mcp.json` and `mcpServers` load order in a Claude Code plugin**

`.mcp.json` at the plugin root is the first place Claude Code reads a plugin's MCP servers from. After it, Claude Code processes each shape declared in the `mcpServers` key of the plugin manifest, `plugin.json`, in the order written. Whenever a server name appears more than once, the later declaration replaces the earlier one. A server defined in the manifest therefore takes the place of a server with the same name in `.mcp.json`.